A platform engineer at a logistics firm renamed the models on the company's LLM gateway, so developers now pick `fast-lane` or `deep-think` rather than Anthropic's IDs. Claude Code doesn't recognize those names, and he wants each friendly name treated as the model it really points to.

The `modelOverrides` setting in Claude Code fits this job. An entry maps a model's Anthropic ID, such as `claude-opus-4-8`, to the gateway alias that stands for it, and the alias then gets the capabilities of the model behind it. He adds an entry for each alias to the settings he distributes to developers.

Because `modelOverrides` is a client-side setting, it works whichever connection method a developer uses: the Amazon Bedrock or Google Cloud's Agent Platform format, the Anthropic Messages format through `ANTHROPIC_BASE_URL`, or a Claude apps gateway sign-in.